**Q: What fields can I fill in to describe an alert in a PagerDuty Events API v2 event?**

The description goes in the `payload` object of the `/v2/enqueue` body. The claude-tag-plugins `pagerduty-api` skill's endpoint reference shows eight fields there. `summary` is brief text shown in the PagerDuty UI, `source` is a hostname or system identifier, and `custom_details` takes arbitrary JSON. The remaining five are `severity`, `timestamp`, `component`, `group` and `class`. A payload using the reference's sample values looks like this:

```json
"payload": {
  "summary": "Brief text shown in PD UI",
  "source": "Hostname or system identifier",
  "severity": "critical",
  "timestamp": "2024-01-01T00:00:00Z",
  "component": "database",
  "group": "prod-us-east",
  "class": "high_latency",
  "custom_details": {"arbitrary": "json"}
}
```